When Claude has run Python with the code execution tool and the standard output is encrypted, a later request to the Claude Messages API carries the result without a `stdout` field. The encrypted text goes in the string `encrypted_stdout` instead. The exit code is still `return_code`, `stderr` is still a string, and `content` still lists `code_execution_output` items by `file_id`. The type for this variant is `encrypted_code_execution_result`.

```json
{
  "type": "code_execution_tool_result",
  "tool_use_id": "TOOL_USE_ID",
  "content": {
    "type": "encrypted_code_execution_result",
    "content": [],
    "encrypted_stdout": "ENCRYPTED_STDOUT",
    "return_code": 0,
    "stderr": ""
  }
}
```